**Earlier thinking blocks and the Claude model**

Earlier thinking blocks are the blocks of Claude's reasoning that came from previous assistant turns in a Claude API conversation. Which of them are kept depends on the model, so the behavior of one Claude model can't be assumed for another. Retention by the model is a separate question from what the application sends. The application returns each assistant turn exactly as it came, and a thinking block that was edited, reordered or dropped from a run of blocks in any assistant turn can trigger a 400 error.